**Generating and listing activation codes for Zoom Phone common areas**

When new activation codes are needed for common areas in Zoom Phone, the request is a POST whose path ends in the singular word:

```
POST /phone/common_areas/activation_code
```

Its operation ID is `Generateactivationcodesforcommonareas`, written with only the first letter capitalized. Viewing the codes is a separate request with a plural ending, GET `/phone/common_areas/activation_codes`, known as `listActivationCodes`. Both belong to the Common Areas tag, the Zoom Phone API group that contains 17 operations.